**Q: I've heard that when a Claude Code Action PR carries the `breaking-change` label, readers of the release notes see its title and nothing from the description. True?**

That's correct. The release notes show only the pull request's title, so the contributing guide for anthropics/claude-code-action tells authors to make the title say what changes.

The label has two visible effects on a release. Labeled pull requests go in their own section of the release notes, and the release title says `(breaking changes)`. The label is meant for changes where a workflow that works today could fail or behave differently after upgrading, with no change on the workflow's side.